Marta reconciles costs for a game studio. This month the art-tools team's Claude Code total looks too low, and she suspects that one engineer's usage never landed in it.

The studio routes Claude Code through a Claude apps gateway that logs spend by group. The gateway writes a `spend.metered` event to its audit log for each request that counts toward spend, and the team total is the sum of `cents` for each `billing_group` value.

Marta's first step is to pull the engineer's `spend.metered` events that lack a `billing_group` field, then check whether they carry `billing_group_ignored`. A value of `true` means the identity provider didn't send the group the request named. If that field is absent too, she should check the engineer's Claude Code setup and sign-in. She needs to search the studio's log pipeline, because the gateway doesn't store these events.